Claude Fable 5.1 and Claude Opus 5.5 scored within a point of each other when each ran alone at its default effort on Anthropic's internal agentic-coding benchmark, 370 repository tasks graded by each repository's own tests. The released Claude Fable 5.1, at `high`, solved 317 tasks for 85.7%, with one attempt per task on October 7, 2026. Claude Opus 5.5, at `medium`, solved 86.6% of its attempts.